# How to bring earlier sessions, Projects and plugins onto a 3P device

These steps use features that Claude Desktop v1.44121.1 (2026-09-02) added for third-party (3P) deployments. They suit a computer that was in use before an organization ID was configured on it.

1. **Set the organization ID.** Give `deploymentOrganizationUuid` a value. The automatic copy in step 2 depends on it.

2. **Turn on the automatic copy.** Set `claudeAiImport.automatic3pImport` to `true`. This setting was released as a beta. With both conditions met, the app copies the computer's earlier third-party sessions, the ones stored before an organization ID was configured, into that organization's session store.

3. **Let the copy run.** It works in the background and happens once per device. If the app quits partway through, the copy resumes on the next launch. The value of `claudeAiImport.enabled` makes no difference to it, because the two settings operate independently.

4. **Merge Projects that share a name.** The import wizard gained a Duplicates step for the case where an imported Project has the same name as one the person already has. The step offers to merge the imported sessions into the existing Project and to remove the duplicate. The Projects page offers the same merge.

5. **Install plugins.** The release added installing and updating plugins from admin-configured marketplaces on devices where Cowork isn't available. On such a device, a person does this from the Code tab or from the Cowork tab.